**I've wired up plenty of OAuth flows, and my QuickBooks app is now hitting a redirect URI mismatch. I assume that falls under `build-quickbooks-app` in the Intuit Developer plugin for Claude. Correct?**

Correct. Redirect URI registration or mismatch is among the uses that the Claude marketplace listing gives for `build-quickbooks-app`. That component of the Intuit Developer plugin is described as the one for building or integrating QuickBooks through the Intuit Developer Platform. The listing also points to it for reading, creating, updating and confirming workspaces and apps, and for credentials and `properties_id`.